A patent-drawing description tool cancels its own AI surcharge the moment a firm finishes connecting its Claude organization, on the theory that the firm now pays Anthropic. One firm connects, loses the surcharge, and then has every charged request refused.

That firm is billed through a cloud marketplace. Linked billing, a beta feature of Claude Platform OAuth, can't charge organizations billed through AWS, Google Cloud, or Azure marketplaces. The refusal can arrive at either of two points: when the organization tries to link, or on every Claude API request billed to it afterward. A finished link is therefore no proof that the customer is billable, and pricing logic shouldn't depend on it alone. Anthropic never moves a refused charge to the developer automatically. To serve this firm, the tool sends its requests as ones that the developer pays for, with `bill_to` set to `self` or no `billing_policy`.